**Do the request classes and response classes in Anthropic's Ruby SDK share a common ancestor? I want to know which serialization methods I can count on everywhere.**

They do. Every parameter object and every response object in the `anthropic` gem inherits from `Anthropic::Internal::Type::BaseModel`. That parent class supplies conversion helpers such as `#to_h`, `#deep_to_h`, `#to_json`, and `#to_yaml`, so the same calls work on something you send and on something you receive.

```ruby
anthropic = Anthropic::Client.new
param = Anthropic::MessageParam.new(role: "user", content: "Hello, Claude")

message = anthropic.messages.create(
  max_tokens: 1024,
  messages: [param],
  model: Anthropic::Model::CLAUDE_OPUS_5_6
)

puts(param.to_json)
puts(message.to_yaml)
```

`BaseModel` also handles pretty-printing, and that covers the classes themselves as well as their instances.